**Which Claude Desktop policy check applies to SSH and WSL sessions**

A user who works in Claude Desktop over SSH, or who runs a Code session inside WSL, isn't covered by the on-device check for a replaced organization policy. To learn whether Claude Code applies the policy values from Claude Desktop in those sessions, an administrator looks to a separate check for each. For SSH it is policy status on the remote host, and for a WSL Code session it is policy status in WSL. The on-device check handles the remaining local Claude tab and Code tab sessions.